A hospitality group tracks the booking-system logins it has given Claude in a spreadsheet that keeps going stale. A developer wants an admin page that shows the real list and lets staff add, edit and remove entries.

The Claude Tag API, a beta for Claude Enterprise organizations, has five requests for a Bundle's credentials, which map onto that page. Each path follows `https://api.anthropic.com/v1/organizations/claude_tag/bundles/{bundle_id}`.

- The table view calls `GET /credentials`, which answers with a paginated list.
- The detail view calls `GET /credentials/{credential_id}` for a single credential.
- The add form sends `POST /credentials` and receives the new credential.
- The edit form sends `POST /credentials/{credential_id}` and receives the updated credential.
- The remove button sends `DELETE /credentials/{credential_id}`.

Updates use `POST` on the credential's own path. The delete response reports the removed ID in `bundle_credential_id`, which tells the page which row to drop.